**Conversation memory in the Claude Agent SDK for Python**

A research agent often needs to ask a second question that depends on the answer to the first. The Claude Agent SDK for Python offers two ways to run an agent, and only one of them supports this. The `query()` function creates independent, stateless sessions, so nothing from one call is available to the next. `ClaudeSDKClient`, opened with `async with`, keeps conversation state for all the queries sent inside the block.

Each turn has two steps. The program sends a prompt with the client's `query()` method, then iterates over `receive_response()` until the agent completes.

```python
from claude_agent_sdk import ClaudeAgentOptions, ClaudeSDKClient

MODEL = "claude-opus-5-5"

RESEARCH_SYSTEM_PROMPT = """You are a research agent specialized in AI.
When providing research findings:
- Always include source URLs as citations
- Format citations as markdown links: [Source Title](URL)
- Group sources in a "Sources:" section at the end of your response"""

messages = []
async with ClaudeSDKClient(
    options=ClaudeAgentOptions(
        model=MODEL,
        system_prompt=RESEARCH_SYSTEM_PROMPT,
        allowed_tools=["WebSearch"],
        setting_sources=[],
    )
) as research_agent:
    await research_agent.query("What are the top AI startups?")
    async for msg in research_agent.receive_response():
        messages.append(msg)

    await research_agent.query("How are they funded?")
    async for msg in research_agent.receive_response():
        messages.append(msg)
```

The word "they" in the second prompt works because the second `receive_response()` loop builds on the context of the first. Sent through the standalone `query()` function, that prompt would carry no information about which startups were meant.

Research standards belong in the `system_prompt` option. The prompt above, taken from the Claude Cookbook's research agent, makes results verifiable with three rules: URLs are always cited, each citation is a markdown link of the form `[Source Title](URL)`, and the links are collected under a closing "Sources:" heading.